**Q: Our policy doesn't let us consent to third-party multi-tenant apps in Entra. Does that rule out Claude for Outlook?**

It doesn't. Claude for Outlook needs Microsoft Graph permissions to read mail and calendar data, but the consent can go through an app that you own. Register your own single-tenant Microsoft Entra application with the same delegated Graph permissions: `Mail.ReadWrite`, `Calendars.Read`, `User.Read`, and `offline_access`. Then give that application's client ID to the setup wizard, which generates the add-in's manifest files for a third-party platform deployment, as `graph_client_id`.